The launch-your-agent skill's API reference says to parse Claude Managed Agents responses with Python instead of jq. Session payloads embed the agent's `system` prompt with literal newlines and control characters, and jq rejects them. The reference pairs curl's `-o /tmp/resp.json -w '%{http_code}\n'`, which saves the body and prints the status code for readable errors, with a non-strict decoder:

```bash
python3 -c "import json,sys; d=json.JSONDecoder(strict=False).decode(open('/tmp/resp.json').read()); print(d['id'])"
```